**A teammate wants to paste a never-expiring token into our vault. Should I push back?**

*We're writing an `anthropic_beta_vault_credential` with the Anthropic Terraform provider. The vendor's docs mention OAuth, but a static token looks quicker to set up.*

If the service supports OAuth, yes. The recommended choice there is an `mcp_oauth` credential with a refresh token, preferred over a long-lived static token. The preference applies only where the service offers OAuth.

Whichever type you pick, two rules hold. The credential's `mcp_server_url` must be the same URL as the agent's `mcp_servers` entry, since the API matches on URL alone. Secret arguments are write-only, never stored in state or plans, and the variables that supply them should be declared with `ephemeral = true`.